**Q: I've maintained my CLAUDE.md by hand for a while and I like it short. Does claude-md-improver have any rules against padding?**

It has one, titled "Keep it minimal", among the update guidelines that it marks as critical. The claude-md-improver skill, part of the CLAUDE.md Management plugin in anthropics/claude-plugins-official, tells Claude to avoid four things when proposing updates to a CLAUDE.md project context file:

1. Restating what is obvious from the code
2. Generic best practices that are already covered
3. One-off fixes that are unlikely to recur
4. Verbose explanations where a one-liner suffices

Conciseness also appears in the skill's scoring, where it is one of six criteria and checks for verbose explanations or obvious information.